**I'm writing a thin HTTP wrapper for the Claude API. For the call that regenerates an organization webhook's signing secret, are `anthropic-version` and `anthropic-beta` both mandatory?**

Only `anthropic-beta` is. On `POST /v1/organizations/webhooks/{webhook_endpoint_id}/regenerate_signing_secret`, `anthropic-version` is an optional string. The `anthropic-beta` header is typed as an array of `AnthropicBeta` values, and `webhooks-2026-10-07` must be among them, because organization webhook endpoints are in beta. Omitting it yields a `404`, as if the API did not exist.

A request that sends both headers uses lines like these:

```
anthropic-version: 2026-10-21
anthropic-beta: webhooks-2026-10-07
```

In your wrapper, treat the version as optional and always add the webhooks beta value.